**Claude Tag**

Claude Tag puts Claude in a team's Slack. It adds Claude to Slack channels as a teammate, and the whole team can see that teammate, steer it, and hand work to it. Among the Claude products, Claude Tag is the one to choose when an entire channel should be able to see and steer what Claude is working on.